Claude Mythos 5, available to organizations verified through Anthropic's verification programs, has a context window of 1M tokens. Its maximum output is 128K tokens, a figure that is the limit on the synchronous Messages API. As input, Claude Mythos 5 accepts both text and images, and the output that it produces is text.